Copying a single value from the Claude Console is not enough to run a Console-built agent from code. Creating a session in Claude Managed Agents (beta) references two values, one identifying the agent and one identifying the environment. They are called the agent ID and the environment ID, and Console supplies both. The Python SDK example below uses `agent_01J8XkN5uT3vHpLqRfWdY2` for the first and `env_01K2mPsT7hNwR4jXuLvCqD8` for the second.

```python
session = client.beta.sessions.create(
    agent="agent_01J8XkN5uT3vHpLqRfWdY2",
    environment_id="env_01K2mPsT7hNwR4jXuLvCqD8",
    title="My first session",
)
```